**Limiting a research worker to reading and searching**

A worker that gathers information needs only five tools: `read`, `glob`, `grep`, `web_fetch` and `web_search`. Claude Managed Agents (beta) supports that restriction by starting from nothing and naming what is allowed. With the Python SDK, the `agent_toolset_20260401` entry disables everything in `default_config` and lists the permitted tools in `configs`:

```python
allowed = ("read", "glob", "grep", "web_fetch", "web_search")
worker = client.beta.agents.create(
    name="Web researcher",
    model="claude-haiku-5-5",
    tools=[{
        "type": "agent_toolset_20260401",
        "default_config": {"enabled": False, "permission_policy": {"type": "auto"}},
        "configs": [{"name": n, "enabled": True} for n in allowed],
    }],
)
```